**/eval-builder in Claude Code: announcement**

`/eval-builder` is a Claude Code command that Anthropic announced in beta on December 14, 2026, in a changelog entry titled "Tune code review with /eval-builder". The command looks back at a team's past bugs and shows which of them `/code-review`, Claude Code's code review command, would have caught. A team uses that result to tune the rules that `/code-review` follows.